**Q: If I split fast mode traffic between Claude Opus 5.5 and Claude Opus 5.6, do I get twice the throughput allowance?**

No. Fast mode, Claude Platform's option for higher output tokens per second, has its own rate limit, and Claude Opus 5.6 and Claude Opus 5.5 draw on a single shared one on platforms where both models have fast mode. Fast tokens spent on `claude-opus-5-6` reduce what is left for `claude-opus-5-5`, and the reverse is also true.

Plan capacity for the two models' combined fast mode traffic. For Claude Opus 5.6, fast mode is available on Claude Models on Google Cloud (Anthropic managed) and Claude Models on Google Cloud (Google managed). On the Google managed platform, Google Cloud manages rate limits and quotas.